A company's only employment lawyer is deciding whether a new tool is worth an afternoon, and asks how long it takes before it reflects how she works. The tool is the employment-legal plugin in Anthropic's claude-for-legal repository. Its cold-start-interview skill builds a practice profile, the configuration that holds her jurisdictions, review triggers and escalation rules.

The skill's closing note makes its own claim about timing: "Ten minutes of setup gets you a working profile. A month of use gets you one that reads like you wrote it yourself." The same note says the profile gets better with use and describes how to refine it. Output that feels off usually marks a position to tune, and she can say "update my playbook to prefer X", re-interview one part with `--redo <section>`, or edit the config file. Setup starts with:

```
/employment-legal:cold-start-interview
```